The `initialize()` method of `EmailSyncService`, defined in the Listeners specification of the email-agent demo (anthropics/claude-agent-sdk-demos), loads the listener files. A listener is a TypeScript file that exports a `config` object and a `handler` function and reacts to an event such as `email_received`. The method is async and has a single statement, which awaits `loadAllListeners()` on the service's `ListenersManager`:

```typescript
async initialize() {
  await this.listenersManager.loadAllListeners();
}
```